The deal-screening skill in Anthropic's GitHub repository anthropics/financial-services finishes with Step 4, "Output". What it produces is a screening memo of one page, written to be suitable for sharing with partners or for an IC (investment committee) quick screen. The repository's README adds that its agents draft analyst work product for review by a qualified professional and do not make investment recommendations, with every output staged for human sign-off.